In an event-ticketing back office, one helper agent reads a calendar through an MCP server and another reads sales data through a second one. The developer stored only the calendar login, then searched for a place to attach a separate login to the sales helper.

Claude Managed Agents (beta) keeps these logins as vault credentials, and in a multiagent session they are session-scoped. The `vault_ids` passed at session creation apply to every thread, meaning each agent's separate conversation. To authenticate MCP servers, include a credential for every server used across all agents, here both calendar and sales. In the Python SDK:

```python
session = client.beta.sessions.create(
    agent=lead_agent.id,
    environment_id=environment.id,
    vault_ids=[vault.id],
)
```

Which servers an agent can reach is a separate matter, set by the servers its own definition declares.